An engineering manager's team picks models in Claude Code by short names instead of full identifiers. She wants to decide for herself which exact model each short name stands for.

Those short names are model aliases, and Claude Code 1.0.88 introduced two environment variables for controlling them:

```
ANTHROPIC_DEFAULT_SONNET_MODEL
ANTHROPIC_DEFAULT_OPUS_MODEL
```

Between them, the variables control the aliases `opusplan`, `opus` and `sonnet`. She sets them in the environment where her developers run `claude`, giving each the model she has chosen.

One of her developers customizes the status line, and the same 1.0.88 release has something for him: the status line input began to include a field named `exceeds_200k_tokens`.